A support engineer at a real-estate software company is writing canned replies. The company offers Enterprise Frontier Safeguards (EFS) to brokerages through its Claude-based assistant, and brokerages keep asking how Safety Cases are handled. His shortcut is to answer each ticket with a link to Anthropic's Enterprise Frontier Safeguards FAQ.

That link won't fit these readers. The Enterprise Frontier Safeguards FAQ doesn't cover a company that gets EFS through a platform, and every one of these brokerages gets it that way. The platform is its customers' contact for Safety Cases.

He writes replies for the brokerages' actual arrangement. The platform's team reviews Safety Cases when the platform holds the bucket. A brokerage that holds its own bucket reviews its own cases, and the platform can't respond to those.